# Documentation Drift: The Mintlify Case

Documentation drift is the mismatch that opens up when code changes and the pages describing it do not. Anthropic's case study of Mintlify, a developer documentation platform, describes the forms it took among Mintlify's customers: API endpoints changed, code examples became outdated, and parameter names drifted. Such errors often went unnoticed for weeks or months. Technical writers who reviewed commits by hand could not keep pace with the volume of changes, and the resulting gaps eroded developer trust. A second problem sat alongside drift, as developer relations teams were overwhelmed by repetitive questions that the documentation already covered.

Mintlify addressed drift with an automated maintenance agent built on Claude. The agent monitors code repositories, and when it detects a difference between code and docs it automatically generates a pull request. A typical trigger is an API endpoint that has changed while the documentation still references the old version. One enterprise customer reported that 43 outdated code examples were identified and fixed in the first month alone, and Mintlify customers reported saving 8-12 hours per week on documentation maintenance.

For the repetitive questions, Mintlify deployed a Claude-based documentation assistant. At one enterprise customer, developer satisfaction scores rose from 3.8 to 4.6 out of 5 after implementation, with developers particularly appreciating instant answers during off-hours. The case study put the savings at hundreds of support hours monthly for customers with thousands of API developers.

At the time of the case study, Mintlify was extending this work by building multi-repository documentation orchestration to keep related codebases consistent, and it was exploring proactive documentation intelligence to find gaps before they turned into support issues.